Exporting a complete transcript of a Claude Managed Agents (beta) session is not something the live connection can do. An SSE (Server-Sent Events) stream hands over only what happens after it opens, which suits following an agent in real time but leaves out everything that came before. A job that needs the record from the first event has to page through the session's history instead. The endpoint for that is the paginated list, `GET /v1/sessions/{id}/events`.